**Agent tool parameters: `description`, `prompt`, `subagent_type`**

The Agent tool in the Claude Agent SDK (named `Task` before claude-agent-sdk 0.2) is what a main agent calls when it decides to use a subagent, a specialized agent defined in `.claude/agents/`. The call carries the parameters `description`, `prompt` and `subagent_type`. In the Claude Cookbook's Python chief of staff example, a hiring question leads to a call with parameters like these:

```json
{
  "description": "Analyze hiring impact",
  "prompt": "Analyze the financial impact of hiring 5 engineers...",
  "subagent_type": "financial-analyst"
}
```

Here `subagent_type` names the financial-analyst subagent.